The "Complete Integration Example" in "Meeting Details with Event Subscription", a use case of the Zoom plugin for Claude (`partner-built/zoom-plugin` in the `anthropics/knowledge-work-plugins` GitHub repository), is a Node.js server that its header comment calls a Meeting Dashboard Integration. It loads three modules: Express, axios and crypto. The comment lists two skills in order: `zoom-rest-api`, which gets meeting details, and `webhooks`, which supplies real-time event updates.

```javascript
const express = require('express');
const axios = require('axios');
const crypto = require('crypto');

const app = express();
app.use(express.json());
```